**Q: Adding a playlist to a Zoom Video Management channel is listed under `video_mgmt:write:playlist`, the same as creating one, right?**

No. The granular OAuth scopes reference in the partner-built Zoom plugin's oauth skill (`anthropics/knowledge-work-plugins`) lists `video_mgmt:write:playlist` for "Create a playlist", but the endpoints that handle a channel's playlists have separate scopes built on `channel_playlists`:

- Add channel playlists: `video_mgmt:write:channel_playlists`
- List channel playlists: `video_mgmt:read:list_channel_playlists`
- Delete channel playlists: `video_mgmt:delete:channel_playlists`

Each of the three is also listed with an `:admin` suffix, such as `video_mgmt:write:channel_playlists:admin`. They sit in the same Playlists table as the scopes for creating, listing, updating and deleting playlists, which makes the two sets easy to confuse.